**The `suspicious` field in `summary.json`**

`suspicious` is a one-line string written into a round's `summary.json` in the `/claude-api hillclimb` workflow, which iterates on a Claude-powered app against a fixed eval. It records doubt about an implausibly large score jump from an LLM judge, so the concern stays attached to that round's variant. The full report viewer displays it as a warning badge. An illustrative entry, with the file's other fields omitted:

```json
{
  "suspicious": "Score jump is larger than this change explains; judge may be rewarding a surface pattern"
}
```